Sending a finished job's result first, waiting for Claude's response, and only then passing on what the user typed takes two requests on the Claude Messages API. The usual approach with async tools after Claude ends its turn is a single message with the `tool_result` block ahead of the text. The two-request order exists for one model, which is more likely to ignore the delayed outcome of a running call when user text accompanies it. That model is Claude Haiku 5.5, and applications running async tools on it should keep the two apart.